**`tool_choice` in Message Batch `params`**

`tool_choice` is an optional parameter that tells the model how to use the tools provided with a request. In the Claude Message Batches API (`POST /v1/messages/batches`), it belongs in the `params` object of an individual request, next to the `tools` array that defines the tools. Four behaviors are possible: the model can use one specific tool, use any available tool, decide by itself, or use no tools at all.